**Claude apps gateway: telemetry and audit log paths**

Claude apps gateway never sends telemetry or its audit log to Anthropic. Telemetry consists of OTLP (OpenTelemetry Protocol) metrics, plus logs and traces if you opt in to them, and it follows the path Claude Code CLI → gateway → your collector. The audit log follows a different path: the gateway writes it to stderr, and from there it goes to your aggregator.